**`permission_policy` on the `bash` and `edit` tool blocks**

`permission_policy` is an optional attribute of the `bash` and `edit` blocks under `tools.agent_toolset_20260401.configs` in the `anthropic_beta_agent` resource of the Anthropic Terraform provider. It controls whether calls to that tool are auto-approved or require confirmation. Its options are `always_allow`, `always_ask` and `auto`, each a block with no attributes of its own.

```terraform
tools = [{
  agent_toolset_20260401 = {
    configs = [
      { bash = { permission_policy = { always_ask = {} } } },
      { edit = { permission_policy = { always_allow = {} } } },
    ]
  }
}]
```